Searching the codebase of a wind-farm maintenance log analyzer for "opus" returns three hits: `claude-opus-4-20250514`, `claude-opus-4-1-20250805` and `claude-opus-4-5`. The developer wonders whether each needs a different successor.

One target covers all three on Claude Platform: Claude Opus 5.6, `claude-opus-5-6`. The urgency differs:

- Claude Opus 4 (also called 4.0) retired on Jun 15, 2026.
- Claude Opus 4.1 retired on Aug 5, 2026.
- Claude Opus 4.5 is deprecated, meaning it is retiring soon, with a retirement date of 2027-01-22.

Retired models are no longer available, so the first two hits come first, and the `claude-opus-4-5` call needs to move before its date. These statuses and dates hold for the Claude API, Claude Platform on AWS, Claude Models on Google Cloud (Anthropic managed) and Microsoft Foundry. Amazon Bedrock and Claude Models on Google Cloud (Google managed) set their own schedules.